A recent graduate has built a small Model Context Protocol (MCP) server for fun and now wants to contribute to the protocol itself, perhaps even help maintain it one day. She has no contacts and doesn't know where to begin.

MCP's Interest Groups (for discussing problems) and Working Groups (for producing deliverables) form the on-ramp. SEP-1302, created 2025-08-05 and kept as a Final historical record, lays out four steps:

1. Join the Discord, follow the conversation in relevant Interest Groups, attend live calls and participate.
2. Offer to facilitate calls, and contribute use cases to SEP proposals and other work.
3. Once comfortable contributing to deliverables, contribute to Working Group work.
4. Keep this up for a period of time to get noticed by Working Group maintainers and nominated as a new maintainer.